**When a planning session resumes with a new session's permission mode**

If you left a Claude Code conversation in plan mode and a terminal resume gave you a new session's permission mode, one of three things explains it. The command included `--fork-session`, a deny rule takes away the `ExitPlanMode` tool, or `permissions.denyInsteadOfPrompting` is turned on.

With none of those present, and no `--permission-mode` or `--dangerously-skip-permissions` override, the conversation returns in `plan` mode. Terminal resume here covers commands without `-p`: `claude --continue`, `claude --resume` with a session ID, and `claude --resume` with a name that only one session has.